The pg-aiguide plugin, found in the Claude marketplace, lets an agent do two things: search documentation and learn database skills. The documentation it searches covers Postgres, which the listing abbreviates as "pg", and Tiger. The listing's one-line summary of the plugin reads "Search pg and Tiger docs, learn database skills".